**Q: How do I tell whether the record I published for the MCP Registry matches the key I'm logging in with? I rotated keys recently and I've lost track.**

Rerun the login command, so that you compare against the freshly derived public key. Every `mcp-publisher login dns` or `mcp-publisher login http` invocation for the official MCP Registry (in preview) prints an `Expected proof record:` line, for example:

```text
Expected proof record:
v=MCPv1; k=ed25519; p=CmELkdW27Q+pySZRD1ezkXAG/SbeDhGWAjtuKKMKixg=
```

Put that output next to the MCPv1 record you published, either the DNS TXT record or the `mcp-registry-auth` file. Two fields must match the current command's output: `k=`, the algorithm, and `p=`, the public key.